Two unrelated families named Nguyen are clients of the same practice, and their advisor asks Claude for an estate review of "the Nguyens". She wonders which family she will get. The estate-and-tax-brief skill in Anthropic's Claude for Financial Advisors plugin covers this with a disambiguation rule. Its one required input is the household name, and if that is missing, Claude is told to ask for it before doing anything else. The rule then tells Claude to confirm the household before pulling anything, the same as every other skill in the plugin. If more than one household matches the name, Claude is to show the candidates and ask which one is meant. The skill adds: "Never proceed on a name match alone." Pulling from the connected systems begins only once identity is confirmed.